**Save after each round, not at the finish**

Saving progress only when a hill-climbing run ends leaves a replacement session with nothing to resume from if the run is cut short. A loop that tunes a Claude-powered app against an eval therefore records its position every round. Scores alone may be insufficient: a proposer or analyzer living in a separate long-running session needs its input traces, its input scores and its reasoning per change stored under the flow directory too, or it cannot be rebuilt. The files a fresh session reads to pick up at the exact stopping point are `_state.json` and the `vN/` directories.